**Getting a model's guidance in the middle of a turn**

An agent in Claude Managed Agents (beta) can keep doing the work itself while asking another model for guidance mid-turn, from the session's primary thread (its session-level event stream). Don't add that model to `predefined_agents`, which lists agents for delegation or workflows. Enable it, on platforms other than Amazon Bedrock, through the separate `advisor` key of the `multiagent` block:

```json
{
  "multiagent": {
    "type": "multiagent_20261001",
    "advisor": {"type": "enabled", "model": "<model id>"}
  }
}
```